# Worked Example: Three Tasks with the Black Diamond Plugin for Claude

According to its Claude marketplace listing, the Black Diamond plugin is built for advisors and operations teams who are prepping for client meetings, researching billing questions, or scanning the book (their set of clients and accounts) for opportunities. The illustrations below pair each of those situations with capabilities that the listing names.

**Before a client meeting.** An advisor starts by asking Claude to look up the client and the client's accounts. From there, the advisor pulls performance and holdings, which the plugin can provide down to the tax lot, meaning an individual purchase within a holding. If the client has private fund investments, the advisor can track that private fund activity too. Client reports can be run on demand, so the advisor might finish by requesting one.

**With a billing question in hand.** A member of the operations team looks up the account concerned and then reviews its fees and transactions, both of which the listing includes among the things users can examine through the plugin.

**While scanning the book.** An advisor asks Claude to find rebalancing opportunities, where holdings could be adjusted back toward their intended mix, and tax loss harvesting opportunities, where selling at a loss could offset taxes. The plugin does more than identify these cases: the listing states that users can also launch rebalance sessions through it.